# Where is the obstacle? Locating the cause of a refused plugin upload

Some Plugins API refusals have a cause outside the uploaded files. For Claude Enterprise organizations, the value of `error.details.error_code` shows where to look.

## In the place the request was sent from

A 403 with `sandbox_egress_restricted` concerns the origin of the call. The request came from a sandbox in which Claude runs code, and that sandbox has restricted network access. Send the request from outside the sandbox.

## In the organization's encryption key

A 400 with `cmek_key_disabled` or `cmek_key_network_blocked` reports that the customer-managed encryption key is unavailable. Uploads return this error while the key stays unavailable, and restoring the key clears it.

## In a plugin that already exists

A 409 with `plugin_name_taken` means that the marketplace holds the name already. The plugin in `details.plugin_id` might be someone else's work, so get it and read `created_by` to see who made it. That field is `null` when no creator is recorded. Add versions to it only when it is the plugin you intended to update. Pick another name when it is not, or when `plugin_id` is missing from the error.

## In an organization skill

A 409 with `skill_name_taken` arises when a plugin in the library marketplace has a skill with the same name as an organization skill. `details.skill_name` identifies it. Either side can give way: the publisher can retry with an upload or version that has no skill of that name, or the organization skill can be removed in claude.ai.